**Q: Does BM25 actually fix the bad results on ID lookups, or is it only theory?**

It fixed them in the worked example of the Claude Academy course "Claude with Amazon Bedrock". BM25 (Best Match 25), a lexical search algorithm, ranks sections containing the exact search term above sections that are semantically related but lack it. When the query about incident "INC-2023-Q4-011", which had failed under semantic search alone, was run through BM25, the results surfaced the Software Engineering and Cybersecurity sections. Those are the ones that actually discuss the incident. The unrelated Financial Analysis section, which semantic search had returned, was no longer surfaced in their place.